Concert seats can be held only by a function inside a ticketing company's own PHP backend, yet its agent must be able to request a hold and learn the outcome.

Custom tools in Claude Managed Agents (under `$client->beta` in the PHP SDK) cover this: the agent's call arrives as an `agent.custom_tool_use` event, and the backend replies with a `user.custom_tool_result` event. Before touching any seats, the code checks the event's `evaluated_permission`. A call marked `ask` has to be confirmed before the tool runs. A call marked `deny` is never run and never answered.

Once the call is cleared and the function has finished, the reply is sent like this:

```php
// $event is the agent.custom_tool_use event
$client->beta->sessions->events->send(
    $session->id,
    events: [
        [
            'type' => 'user.custom_tool_result',
            'customToolUseID' => $event->id,
            'content' => [['type' => 'text', 'text' => 'Seats B4 and B5 held.']],
        ],
    ],
);
```